**What does a working curl command for archiving a Managed Agents session look like?**

*I'm new to this. What JSON do I have to put in the body when I archive a session on api.anthropic.com?*

None. The Claude API example for Archive Session, part of the Managed Agents beta, sends an empty POST and declares that with `Content-Length: 0`. The session ID travels in the URL. Set `SESSION_ID` and `ANTHROPIC_API_KEY` in your shell, then run:

```bash
curl https://api.anthropic.com/v1/sessions/$SESSION_ID/archive \
    -X POST \
    -H 'Content-Length: 0' \
    -H 'anthropic-version: 2026-10-21' \
    -H 'anthropic-beta: managed-agents-2026-04-01' \
    -H "Authorization: Bearer $ANTHROPIC_API_KEY"
```

Your API key goes in the `Authorization` header as a bearer token, and a successful call returns the session object.